**An old proxy value that came back**

After an update, several engineers at a logistics company found Claude Desktop using a proxy address they had entered long ago. Their device administrator had pushed a short profile containing only `disableWslSessions`, and she had assumed it overrode everything that users had set.

Claude Desktop v18.19841.1 (2026-12-01) changed how such profiles work. A mobile device management (MDM) profile with only app-behavior keys, such as `disableWslSessions`, overrides user values only for the keys it sets and for keys that could undo them. In third-party deployments, the same limit holds for server values. Other values, such as an old proxy, began to apply, which explains what the engineers saw.

A key that is missing from the profile is not enforced by it. To enforce an app-behavior key, the administrator adds that key to the profile.